`batch.id` is the identifier on the object that `client.messages.batches.create` returns in the Claude API Ruby SDK. Later calls such as `retrieve`, `results_streaming` and `cancel` take it as their argument. Store it as soon as the Message Batch is created, because processing can take up to 24 hours.

```ruby
# requests: an array of { custom_id:, params: } hashes
batch = client.messages.batches.create(requests: requests)
puts "Created #{batch.id}" # store it
```